**Q: I've read the MCP spec, an extension doc, and my host's docs, and they seem to disagree on what to do with `content` versus `structuredContent`. Am I misreading something?**

Probably not. The Model Context Protocol's Core Primitives Working Group recognizes this as a real problem and calls it "tool result shape." The group's description has two parts. First, the MCP result contract mixes format and audience across `content`, `structuredContent`, `outputSchema`, and audience annotations. Second, specifications, extensions, and host documentation give conflicting guidance on how results are handled, which matches what you ran into. The group's charter points to pull request #2 in the `modelcontextprotocol/core-primitives-wg` GitHub repository for the problem statement.